About ten drafted tasks stand in when a team has no eval, or has only evals that fall short of testing the whole system. Two things are requested first: some real requests, and a safe way of running the system on a test request. The tasks run only after the user has corrected each one's definition of done. That is how the single-agent-loop skill, in Anthropic's single agent loop kit, begins without a ready-made eval.